**Does `dd-checklist` still work with no company name?**

It does. The `dd-checklist` slash command, which generates a due diligence checklist and belongs to the private-equity plugin in Anthropic's anthropics/financial-services repository, takes a company name as its argument. The header of the command file shows the hint:

```
argument-hint: "[company name]"
```

When you supply a name, the command tells Claude to use it. When you leave it out, Claude is instructed to ask you for the target company and the deal details. The file puts it this way: "If a company name is provided, use it. Otherwise ask the user for the target company and deal details."